The `read` tool is required by skills in Claude Managed Agents. That dependency limits `agent_with_overrides`, the object that changes an agent's configuration for one session: a request that clears `tools` (with `null` or `[]`) is rejected with 400 whenever the session's effective `skills` is non-empty. "Effective" means the skills the session would actually have, whether inherited from the agent or set by the override. For an agent that has skills, this Python call fails:

```python
client.beta.sessions.create(
    agent={"type": "agent_with_overrides", "id": agent.id, "tools": []},
    environment_id=environment_id,
)  # 400 when the effective skills list is non-empty
```